Nadia's three-person security team at a manufacturing firm has a recurring task that they would like an agent to handle. All three know threats well, but none of them is a programmer, and the engineering group has no time to help.

Charlotte AI AgentWorks, the custom agent development part of CrowdStrike Charlotte AI, is designed for defenders in her position. It lets a team build, test, deploy and manage security agents, and the configuration is done in natural language without writing code. Nadia would describe three things in ordinary words: the goals the agent should pursue, the data it works with, and how it should behave. The Claude Marketplace listing says that AgentWorks lets "any team" do this quickly and calls the results "trusted security agents."